After a trade show, an account executive has a spreadsheet with names and company names and little else. She cannot call anyone without a number, and she does not know which of the firms are growing or recently funded.

Enrichment, the step of adding missing details to a record, is one of the things the Crustdata plugin for Claude does. For people, Crustdata adds work emails and phone numbers, full work history and education. For companies, it adds data such as industry, headcount growth, funding rounds, investors, tech stack and web traffic. With the person data she can contact the people she met, and with the company data, headcount growth and funding rounds for instance, she can decide which firms to approach first.